`transcriptsStorage` and `safeguardsStorage` are the Java and PHP SDK names for the Claude Admin API fields `transcripts_storage` and `safeguards_storage`. The C# and Go SDKs start the same names with a capital letter: `TranscriptsStorage` and `SafeguardsStorage`. These fields appear in the request that attaches a bucket to a workspace for Enterprise Frontier Safeguards (EFS). In a workspace already linked to a customer, both are set to the same bucket.